**Image limits: 2,576 pixels and 4,784 visual tokens**

The per-image limits on Claude Sonnet 5.6 are higher than on Claude Sonnet 4.6, Claude Sonnet 4.5, Claude Sonnet 4 and Claude Haiku 4.5:

| Limit | Those models | Claude Sonnet 5.6 |
| --- | --- | --- |
| Long edge | 1,568 pixels | 2,576 pixels |
| Visual tokens | 1,568 | 4,784 |

As a result, a 2,000×1,500 image takes about 2.5 times as many tokens. Code that rescales point or bounding-box coordinates must switch to the new values, since the old ones can yield wrong coordinates without any error.